Priya leads a platform team and has been handed a set of prompts and scripts for moving a codebase into a new language. Before she commits engineers to it, she wants evidence that someone has run it on real code, and she wants to know what went wrong when they did.

The Claude Code Migration Kit (GitHub repository anthropics/code-migration-kit-with-claude-code) keeps that evidence in `RUN-NOTES.md`. The kit's prompts and scripts were dogfooded before publishing, meaning they were tried on actual migrations, and the file calls itself "the receipts: what ran, what broke, what changed because of it." It covers runs such as a Python to TypeScript port of toml 0.10.2 and a C to Rust port of tinyexpr. Priya should also note that the README labels the repo reference code that is not actively maintained.